**Five credentials in the openshell-policy quickstart, compared**

The `openshell-policy` directory of Anthropic's claude-quickstarts repository runs Claude Managed Agents sessions in NVIDIA OpenShell sandboxes, each held under a signed ceiling on network access. Three host services do the work: a dispatcher that serves sessions, a reviewer that decides on rules agents propose, and an audit collector. Three credentials come from the `../openshell` demo and two are new.

| Credential | Purpose | Where it lives |
|---|---|---|
| Operator's own credential | Creates agents and sessions | Never with the dispatcher, because `start.sh` drops it. The reviewer needs it only in `claude` mode or to send interrupts, as do `stop` and `resume`. |
| Environment key | Polls the environment's work queue | Stays on the sandbox host. |
| Session token | Authenticates one session | The only one that a sandbox's workload holds, and only for its own session. |
| Gateway client certificate (new) | Manages every sandbox and approves any rule | With the dispatcher, reviewer and collector. With gateway TLS on, the Docker driver also hands it to each sandbox's supervisor container. |
| Policy owner's signing key (new) | Signs ceilings | On no machine that runs agents. |

The agent's container cannot read the supervisor container that receives the gateway certificate.

The session token is different, since the agent can read it. The agent's shell can use the six routes that the base policy allows. Four of them are pinned to the agent's own session. The other two, the work item routes, are pinned only to the environment, so on those it is the API's check of the token, and not the sandbox policy, that keeps one session away from another.